**We call `/v1/organizations/usage_report/messages` and `/v1/organizations/cost_report` today. How much survives a move to the Usage and Cost Analytics API?**

Quite a lot of your legacy Usage and Cost API integration stays as it is: the credential, the `anthropic-version` header, the names `starting_at` and `ending_at`, the `[]` suffix on array parameters, the pagination field names, the token and cost field names, and the usage bucket widths `1m`, `1h`, and `1d`.

The newer API is in beta, so every request needs a header that the legacy one didn't:

```
anthropic-beta: analytics-usage-cost-2026-08-24
```

Plan for different timing too. Legacy usage data typically appears within about 30 minutes, and legacy cost data is daily. Analytics data typically refreshes within 4 hours and can take as long as 24.